**Terms accepted ninety minutes ago, still no approval on our AWS account for Bedrock ZDR. Normal? And does approval clear our customers?**

Ninety minutes is past the point to escalate. Anthropic's approval can take a few minutes after you accept the terms, and if it takes more than an hour, you should contact your Anthropic account team.

As for customers, no: the approval is about your AWS account, not about your end customers. Opting in to zero data retention (ZDR) on Amazon Bedrock needs two things to be true. Anthropic has approved the account, and all traffic that isn't eligible has left it.